**Team runbook: two standard session variants**

Our services share one Claude Managed Agents (beta) agent. Both variants below are requested at session creation with an `agent_with_overrides` object, which reconfigures that one session. Most session samples need changes on Amazon Bedrock.

**Variant A: US inference on `claude-opus-5-6`.** The Python reference call is:

```python
session = client.beta.sessions.create(
    agent={
        "type": "agent_with_overrides",
        "id": agent.id,
        "model": {"id": "claude-opus-5-6", "inference_geo": "us"},
    },
    environment_id=environment.id,
)
print(session.agent.model.inference_geo)
```

Always restate the model `id`, because the override stands in for the agent's whole `model` object. Log `session.agent.model.inference_geo` to confirm the pin.

**Variant B: no MCP servers.** Make both changes in a single request:

1. Build a `tools` override that contains the tools the session keeps and omits each `mcp_toolset` entry that points at one of the agent's servers.
2. Clear `mcp_servers` with `null` or an empty array.

Skipping the first change leaves the inherited `mcp_toolset` entries in the session's effective `tools`, and the attempt to clear `mcp_servers` then returns a 400 error.

**Field names by service language.** Owners of non-Python services should use their SDK's spelling:

- Java and PHP write `mcpServers` and `inferenceGeo`.
- C# writes `McpServers`, `InferenceGeo` and `System`.
- Go writes `MCPServers`, `InferenceGeo` and `System`.
- Ruby writes `system_` for the system prompt field that the API calls `system`.